Technicians who service commercial espresso machines ask a support agent about the same parts manual all week. As a workaround, the developer's client sends the whole document again at the start of every conversation.

The Files API on self-hosted Claude Managed Agents removes that repetition. The client uploads the manual once and then shows it to the agent in any message by its ID, across messages and across sessions. The feature fits three needs:

1. An agent has to read images or documents, such as the manual or a photo of a worn gasket.
2. An agent has to work on files in its sandbox and return the results.
3. One file gets reused without being uploaded again.

On a self-hosted server the Files API is in preview and is off until a file store is provided. Requests that upload or use a file need the `self-hosted-files-2026-12-09` beta.